"Web SDK Embedding" is a use-case guide inside the Zoom plugin, a partner-built Claude plugin kept in Anthropic's knowledge-work-plugins repository on GitHub. It explains how to configure a web application to embed the Zoom Meeting SDK or the Zoom Video SDK in iframes. Its topics include iframe setup, CORS (cross-origin resource sharing) headers and cross-origin requirements. Two of the plugin's skills are listed as needed for this work: zoom-meeting-sdk (Web) and zoom-video-sdk (Web).